**New to preserved thinking. If I send a conversation back with its thinking block and change nothing, what should a clean response look like?**

On a Claude model with preserved thinking, such as Claude Fable 5.2 or Claude Sonnet 5.5, with the `thinking-binding-controls-2026-08-01` beta on the request, expect an empty list:

```text
input_transformations: []
```

`input_transformations` is the response field where the Claude API lists entries such as a dropped thinking block. The self-test of the probe script `drop_block_probe.py` checks for this result in its honest replay, which resends a freshly minted thinking block unedited as turn two. An empty array alone doesn't show that the check is running, which is why the self-test follows it with a deliberately edited replay that must report a drop.